**Add manually** is the alternative way to connect a GitHub Enterprise Server (GHES) instance to Claude Code on Team and Enterprise plans. It is meant for networks whose configuration blocks the guided flow, which redirects the browser to GHES with a pre-filled app manifest. An Owner or Primary Owner goes to **Organization settings > Git providers**, clicks **Connect** or **Add instance**, and picks **Add manually** instead of **Set up automatically**. On this path the administrator creates the GitHub App on the GHES instance by hand and gives it the required permissions and webhook events.